**I'm deciding where to host the service that syncs our Claude IP allowlist. The candidate machine is dual-stack. Any network constraints I should plan for?**

Two. First, while your organization's allowlist is on, requests to the IP allowlist Admin API (beta) must come from an address that is on the list. The service that maintains the list is subject to it, so host it somewhere already covered.

Second, IPv4 and IPv6 each need their own range. An IPv4 entry such as `203.0.113.0/24` doesn't cover the machine's IPv6 traffic, and an IPv6 entry such as `2001:db8::/48` doesn't cover its IPv4 traffic. If the dual-stack host might send requests over either protocol, the list needs a range for each one.